`"type": "limit"` with a `max_list_cost` object forms the `budget` of a Claude Managed Agents session (beta `managed-agents-2026-04-01`, raw HTTP). The budget is a hard spend cap with three restrictions: it is measured at list price, its currency is USD only, and it can be added only in the `POST /v1/sessions` request that creates the session.

```json
"budget": {
  "type": "limit",
  "max_list_cost": { "amount": "2500", "currency": "USD" }
}
```

The `amount` is a string of cents, so this example caps the session at $25.00.